A research lab's project coordinator dragged a group of Claude artifacts somewhere by mistake last Friday and cannot remember where it used to sit. She asks the lab's administrator to find the old location so that she can put it back.

He can look up the `claude_artifact_folder_moved` activity in the Compliance API activity feed (`GET /v1/compliance/activities`). It holds both ends of the move as tagged IDs in the form "cfld_...":

- `parent_claude_artifact_folder_id` is the folder directly containing the moved folder after the move. It is absent when the folder was left in no other folder.
- `previous_parent_claude_artifact_folder_id` is the folder that directly contained it before the move.

The second field can be absent for two reasons: the folder was in no other folder, or its earlier location could not be determined. A missing value therefore does not prove that the folder started at the top level.